A build-failure bot at a software company reads logs, tries a fix, reruns the tests and repeats until they pass. Engineers wait a long while for its pull requests, and the developer has so far tried only smaller Claude models.

The candidate list should also include models above the current one in the Claude lineup. A more capable Claude model sometimes finishes a task in fewer turns, so for a looping agent like this, moving up can shorten the wait. It isn't guaranteed: the developer runs each candidate on the eval and compares seconds per completed task, with output tokens per task beside that number.

A larger model costs money. Whatever it adds per fixed build counts against the team's cost limit, so the developer reports that added cost together with any seconds saved.